**What happens to a tolerance nobody stated**

No value gets invented when a drawing omits a feature's tolerance and no general note covers it. The feature is recorded on a list called `unreadables`. Applying a general-note tolerance is allowed and counts as reading, provided the note is cited. Claude works under this read-never-infer instruction on every geometry path of the rfq-to-quote skill in the Claude for Manufacturing plugin. Two further requirements hold on each path: an integrity check runs on both sides of the CAD step, and the line halts at Gate 3, the estimator's review.